**MCP server (TypeScript) × Claude Managed Agents**

The "MCP server (TypeScript) × Claude Managed Agents" quickstart lives at `managed-agents/mcp-server-typescript` in the anthropics/claude-quickstarts GitHub repository. It is a thin MCP (Model Context Protocol) server wrapped around the Sessions API of Claude Managed Agents, which are agents Anthropic runs for you with server-side sessions. Once the server is connected, Claude Desktop, Claude Code or claude.ai can start the agents that already exist in a workspace and chat with them, treating them as if they were tools.